Five steps lead from a private equity deal's assumptions to a finished returns deliverable: collecting the deal inputs comes first, followed by computing base case returns, then building sensitivity tables, then analyzing scenarios, and finally producing the output. This is the order that Claude is told to follow by returns-analysis, a skill that ships with the valuation-reviewer agent plugin in the GitHub repository anthropics/financial-services from Anthropic.